A junior accountant at a logistics firm marks his bank reconciliation as done the moment he finishes it, and his manager objects that nobody has checked it. They need shared meanings for progress labels.

The close-management skill in Anthropic's finance plugin defines five statuses for month-end close tasks. Not Started means the task has not yet begun, possibly because it is waiting on dependencies. In Progress means someone is actively working on it. Complete means the task is finished and has been reviewed or approved, so the unchecked reconciliation does not yet qualify. Blocked means it cannot proceed because of a dependency, missing data or an issue. At Risk means it is in progress but may not meet its deadline.

Blocked and At Risk differ: a blocked task cannot move, while an at-risk task is still moving. The skill gives no financial advice, and qualified financial professionals should review close activities.